Matching on text alone can lead Claude Code to the wrong symbol, for instance when functions in different languages share a name. Anthropic's May 2026 article on large codebases describes a remedy that most large-codebase IDEs already have running behind "go to definition" and "find all references." Exposing it to Claude allows following calls to their definitions and tracing references from file to file, and Anthropic ranks it among the highest-value investments for codebases in several languages. The remedy is a language server protocol (LSP) integration.